`user.created` and `user.deleted` carry different amounts of data in the examples of the Zoom plugin's WebSockets event reference, part of a partner-built Claude plugin. The `user.created` payload object has `id`, `first_name`, `last_name`, `email`, `type` and `created_at`:

```json
"object": {
  "id": "user789",
  "first_name": "Jane",
  "last_name": "Smith",
  "email": "jane.smith@example.com",
  "type": 2,
  "created_at": "2024-01-25T09:00:00Z"
}
```

The `user.deleted` example, sent when a user is removed from the account, shows only `id` and `email`.